Connector review requests in sign-up from your connector (beta) can be stopped in two cases, and each has its own remedy.

* **Canceled:** A change to the OAuth app started a review, which canceled the open request. Request the connector review again after the app's review ends.
* **Blocked:** The Claude Console organization has a data setting such as zero data retention, HIPAA readiness or a customer-managed encryption key, so it can't submit connectors in the Console. Contact Anthropic support.

Sign-up from your connector offers **Continue with Claude** to people who add your connector.